**Web search under `output_config.format`: accepted, uncited**

Web search is allowed in a Claude API request that uses JSON outputs, the feature set through `output_config.format` that makes the response follow a JSON schema. The request succeeds. What it returns is JSON with no citations in it. This outcome differs from enabling the citations feature on a JSON outputs request, which the API answers with a 400 error.